**How to Cancel a Claude Pro or Max Subscription**

These instructions apply to the paid Claude plans Pro and Max. The route depends on whether you can still log in.

*If you can log in*

1. Log in to your Claude account.
2. Click your initials or name in the bottom left corner.
3. Go to Settings > Billing.
4. Find the Cancellation section and click "Cancel."

*What happens next*

The plan does not stop at the moment you click. A Pro or Max cancellation takes effect when the current billing period ends, and you can keep using the paid plan until then.

*When to do it*

Cancel at least 24 hours before your next billing date. That margin is what avoids charges for the next billing period, so check the date before putting the task off.

*If you can't log in*

You may have lost access to the email address you used for the Claude account and be unable to log in as a result. The Support team can help with the cancellation in that case:

1. Contact the Support team from an email address you can access.
2. Put the email address in question, the one tied to the Claude account, in cc on your response.
3. Confirm that you want to cancel the subscription associated with the copied address, so the team can assist.